**Letting an embedded Zoom meeting through CSP headers**

Sites that send Content Security Policy headers need directives that let the meeting SDK run. Scripts need `script-src 'self' 'unsafe-inline' 'unsafe-eval' https://zoom.us *.zoom.us dmogdx0jrul3u.cloudfront.net blob:`, and network connections need `connect-src 'self' https://zoom.us https://*.zoom.us wss://*.zoom.us`. Workers use `worker-src blob:` and styles use `style-src 'self' 'unsafe-inline'`. Each of `img-src`, `media-src` and `font-src` is set to `'self' https:`, while `default-src` and `base-uri` are both `'self'`. Together these directives form the policy that the partner-built Zoom plugin for Claude gives for the Zoom Meeting SDK for Web in its browser support reference.